Two situations stop a go-live on a workspace that uses Enterprise Frontier Safeguards (EFS, beta) with Claude Models on Google Cloud (Anthropic managed). In one, the bucket was already receiving data from a different workspace, which makes newly arriving objects useless as evidence for the new one. In the other, you select the workspace on the Workspaces page of the Claude Console and **Cases, transcripts** (under **Data retention**) either isn't there or doesn't list your bucket. Both lead to the same place ahead of real traffic: your Anthropic account team.